A business development lead at a law firm is preparing a pitch. He is reviewing several patent cases and a few competing firms, and he keeps losing track of which record came from where. He would also like to set aside the useful ones for later.

Two features of the Ex Parte connector for Claude address this. It provides interactive case and firm cards, which keep records and their sources together, so a case or a firm appears along with its supporting material. It also has an optional bookmark permission that lets users save useful items. Saving depends on that permission, and because it is optional he can choose whether to use it. The connector is used with an Ex Parte Enterprise account that has MCP enabled, and record permissions and document availability apply.